**Decision guide: does Azure Skills match the job?**

Three questions help determine whether the Azure Skills plugin, found in the Claude plugin marketplace, is relevant to a piece of work. Each one compares the work with what the plugin's marketplace listing says.

**1. Is the cloud platform Microsoft Azure?**
Azure Skills is an MCP (Model Context Protocol) integration for Microsoft Azure. Its listed coverage is Azure services, deployments and the management of cloud resources, and Azure is the only cloud platform that the listing names.

**2. Is the work being done in Claude Code?**
The listing presents Claude Code as the place from which the plugin's Azure tasks are carried out directly. Someone who works in Claude Code is in the setting that it describes.

**3. Is the task one that the listing names?**
Three kinds of task are stated:

- Deploying resources fits a user who has something to deploy to Azure.
- Monitoring applications fits a user who wants to monitor an application.
- Managing Azure infrastructure fits a user who is responsible for their Azure infrastructure.

**Reading the answers**
When all three answers are yes, the job falls within what Azure Skills is listed as doing. The listing's own sentence on this reads: "Manage your Azure infrastructure, monitor applications, and deploy resources directly from Claude Code." The plugin's page is at claude.com/marketplace/plugins/azure-skills.